**`client.messages.parse()` in the Anthropic Python SDK**

`client.messages.parse()` is the method for structured outputs in the Anthropic Python SDK. You describe the output shape as a Pydantic model and pass it in. Claude's response is guaranteed to validate against that schema and arrives as a typed Python object, so regex parsing, JSON decode errors and defensive `isinstance` checks all go away.

```python
import anthropic
from pydantic import BaseModel

class Relation(BaseModel):
    source: str
    predicate: str
    target: str

client = anthropic.Anthropic()
response = client.messages.parse(
    model="claude-haiku-5-5",
    max_tokens=4096,
    messages=[{"role": "user", "content": "Extract one relation: Saturn V launched from Kennedy Space Center."}],
    output_format=Relation,
)
relation = response.parsed_output
```